The `sub` claim of a decoded JWT-SVID (identity token) shows which SPIFFE ID Idira Secure Workload Access really gives a workload, so it can confirm a Workload Identity Federation rule for the Claude API that was written from an expected ID. Creating the rule with that expected ID and then checking the token's claims is the procedure to follow when your SPIFFE IDs come from a custom SPIFFE ID template.